**The orchestrator's limited role in math-proof's siege skill**

`/math-proof:siege` is a skill of the math-proof plugin for Claude Code. It works on one hard mathematics problem in rounds: a judge writes self-contained questions, called queries, and independent workers answer them. The Claude session that runs the skill acts as orchestrator and does none of the mathematics. Several rules keep it in that role.

The first concerns wording. Judge briefs and worker prompts must be sent verbatim. The orchestrator fills in DIR, the run directory's absolute path, and the other bracketed slots, and changes nothing else. Encouragement, hints, opinions about the problem, deadlines and summaries of results are all forbidden additions.

A second rule limits writing. Query files, answer files (finished or partial), summaries, ledger files, notes.md and proof.md are never written or edited by the orchestrator. It writes only state.md, index.md, the problem copy, the fallback r3_verify.md and result-so-far.md, and it produces the last two by copying or concatenation only. Any other file handling is a copy or move that a step explicitly calls for.

Reading is limited as well. The orchestrator may confirm with `test -s` that an answer file exists, but it does not read further. Whether an answer is finished is decided by the `answers` command of the skill's bookkeeping script.

The last rule governs launches. The skill tells Claude not to pass a `model` to the Agent tool, so judges and workers run on the same model as the session. All workers of a wave, meaning one batch of queries, are launched in a single message so that they run in parallel, and no subagent is ever run in the background.